**Q: Which Claude API speedups make me give something up?**

The ones classed as tradeoffs: fast mode, effort, model choice, turning thinking off, and limits on the longest task. Each buys seconds with something else, and the payment comes in dollars, in capability or in answers.

That cost is why they come last when nothing else sets the testing order. Start with request and display settings (caching, streaming, thinking display), which aim to cut the wait without changing what the model can do. Move on to loop and output changes, such as fewer input or output tokens. Reach for a tradeoff after those, and run it through your quality eval like any other latency change so that you know what the seconds cost you.